An IT administrator at a university keeps a spreadsheet that maps cryptic key IDs such as `ekey_01SDCCSbTxrXDpWc1phhtcfK` to labels that her team can recognize. The sheet keeps drifting out of date.

The label can live on the record itself. The Claude API's Update External Key endpoint accepts a `display_name` body parameter, a human-friendly display name for an external key config. It is optional, takes a string or null, and a string must be between 1 and 255 characters long, so an empty string is too short. The field is always editable, even after workspaces reference the config.

```bash
curl https://api.anthropic.com/v1/organizations/external_keys/$EXTERNAL_KEY_ID \
    -H 'Content-Type: application/json' \
    -H 'anthropic-version: 2026-10-21' \
    -H "Authorization: Bearer $ANTHROPIC_API_KEY" \
    -d '{"display_name": "library-research-key"}'
```

The update is partial, so the fields that she omits remain unchanged.